Count the safe ways to finish the task. If there is just one, as when migration steps for a database must execute in a fixed order, Claude is like a robot crossing a narrow bridge between cliffs and needs exact instructions and guardrails. If many paths succeed, as in a code review where context determines the best approach, the terrain is an open, hazard-free field and general direction suffices. The first case calls for a low-freedom Agent Skill and the second for a high-freedom one.